**Portfolio Performance step of the client-review skill**

Portfolio Performance is Step 2 of the `client-review` skill, found in the meeting-prep-agent plugin of Anthropic's anthropics/financial-services repository. It has Claude fill in a table with three rows: portfolio return, benchmark return and alpha. The columns are five periods: QTD (quarter to date), YTD (year to date), 1-year, 3-year and since inception. The figures are prepared for each account and also for the household aggregate.